A furniture maker named Tobias wants customers to browse his tables and chairs in an app. He can explain what he has in mind, but he has no design drawn up, and he expects to change his mind once he sees a first version.

Jotform App Builder, a connector in the Claude marketplace for no-code apps, works from that starting point. According to its listing, the user describes what they want to build, and Jotform App Builder generates a ready-to-use app. The user can then refine that app through conversation in Claude.

For Tobias this means two steps. He first describes a product catalog, one of the use cases the listing names, in ordinary language. Once the app has been generated, he continues the conversation and asks for changes, such as a different layout or an added form.